**The call that changes an installation setting has a new name**

Fatima manages her organization's plugins with a Ruby script and a few CLI commands. Both write a plugin's installation setting through the beta `set` operation. After upgrading, she looks for `set` and finds a different name.

Version 2.21.0 of the Anthropic Ruby SDK (2026-12-14) added support for plugins and plugin marketplaces outside beta. As part of that, the beta method in the SDK libraries and the command in the CLI that write a plugin's installation setting were renamed:

```
before: set
after:  update
```

`update` is the name they have outside beta, so Fatima uses it either way. The beta plugins methods and commands also stopped sending the `ce-plugins-2026-09-01` beta header, which the API no longer needs. She has no reason to add that header back by hand.